**Where does model reasoning get filed in EFS storage? I assumed it would come along with the Transcript.**

Model reasoning is listed under Sealed Safety Data and under no other category. Customer-owned storage for Enterprise Frontier Safeguards (EFS, in beta) can receive three categories, each with its own contents. Sealed Safety Data covers prompts, responses, and model reasoning, encrypted in Anthropic's format. A Transcript is defined as a readable copy of a prompt and response for your team, and its definition doesn't include reasoning. Safety Correspondence covers Safety Cases, Safety Notices, and your Safety Case Responses, and it never contains prompts and responses.